Greenhouse sensors at a tomato farm report to a tool server that is reachable over the web. The farm's developer has the server's address and needs to tell an agent where to find it.

With Claude Managed Agents (beta header `anthropic-beta: managed-agents-2026-04-01`), a remote MCP server, meaning an outside server that offers tools, is declared in the `mcp_servers` array of the agent's JSON body on `POST /v1/agents`. The entry has three fields: `"type": "url"`, a `name` and a `url`.

```json
"mcp_servers": [
  { "type": "url", "name": "my-tools", "url": "https://my-mcp-server.example.com/sse" }
]
```

The `name` is what the agent's tool entry `{ "type": "mcp_toolset", "mcp_server_name": "my-tools" }` refers to. The `url` matters again when a session starts. No authentication goes in the agent entry, and the session instead attaches a vault through `"vault_ids": ["vlt_abc123"]`. That vault contains credentials for the same MCP server URL that the agent declared.